**Q: For an OAuth-protected server in the MCP Inspector TUI, I figured I log in through the Auth tab first, then connect, then reconnect after the browser step. Right?**

It takes fewer steps than that. Select the HTTP or SSE server in the MCP Inspector TUI and press `c` to connect. If the server requires authorization, the TUI begins the OAuth flow automatically and opens the authorization URL in a browser.

After you authorize, the browser redirect lands on the TUI's loopback listener, a local address that receives the OAuth callback. The connection then completes by itself, so you don't press `c` a second time. The Auth tab (`a`) comes in afterward, when you want to inspect the resulting OAuth state or clear it.